A DevOps engineer named Aiyana has rolled out Claude Code's example HIPAA settings to every company laptop. Her director asks whether that also governs the automation in their GitHub workflows, or an employee working from a home computer.

It doesn't. The HIPAA settings example README in the anthropics/claude-code repository says its files, `settings-hipaa.json` and `managed-mcp-hipaa.json`, don't cover sessions that never read the computer's settings. It names three kinds: the Claude Code GitHub Action, personal accounts on unmanaged computers, and browsers or other apps. The files are deployed onto a computer as `managed-settings.json` and `managed-mcp.json`, so a session that doesn't read those settings isn't bound by them. The README leaves these cases to the organization's identity provider and network controls, and Aiyana takes the question to the colleagues who run those systems.